The backend of a small ferry operator is written in an in-house scripting language with a plain HTTP client and nothing else. Its maintainer, Aoife, wants to register an agent that reformats timetables, with the shell and web access switched off, and needs the exact address and headers to copy.

Claude Managed Agents (beta) accepts raw HTTP. Creating an agent is a `POST` to `https://api.anthropic.com/v1/agents` with four headers: content type, API key, API version and the beta flag. In cURL:

```bash
curl -X POST https://api.anthropic.com/v1/agents \
  -H "Content-Type: application/json" \
  -H "x-api-key: $ANTHROPIC_API_KEY" \
  -H "anthropic-version: 2026-10-21" \
  -H "anthropic-beta: managed-agents-2026-04-01" \
  -d '{
    "name": "Timetable Formatter",
    "model": "claude-opus-5-6",
    "tools": [
      {
        "type": "agent_toolset_20260401",
        "default_config": { "enabled": true, "permission_policy": { "type": "auto" } },
        "configs": [
          { "name": "bash", "enabled": false },
          { "name": "web_fetch", "enabled": false },
          { "name": "web_search", "enabled": false }
        ]
      }
    ]
  }'
```

`ANTHROPIC_API_KEY` holds her key. The `auto` policy means a tool call can pause for approval.